Picture a request that combines a long written report with several chart images and asks for a written analysis. The model must read both text and images, and it only needs to answer in text. The material has to fit within a 1M-token context window, and a synchronous Messages API reply can run to 128K tokens at most. Those input types and limits describe Claude Opus 4.6.